# Troubleshooting: unattended Claude Code runs that stall after updating to 2.1.341

Claude Code 2.1.341, released December 9, 2026, changed three behaviors that automation can trip over. Run `claude --version` to confirm which version is installed.

**A background session or demo waits on a folder trust prompt.**
Cause: 2.1.341 made background sessions and demo mode (`IS_DEMO`) ask for folder trust. To skip the prompt, mark the project as trusted in `~/.claude.json`:

```json
{
  "projects": {
    "C:/work/app": {
      "hasTrustDialogAccepted": true
    }
  }
}
```

The key under `projects` is the folder's path. On Windows, write that path with `/`, as shown, and not with backslashes.

**`claude -p` stops instead of continuing an earlier session.**
Cause: the session belongs to a different account or API key. Version 2.1.341 began rolling out a check that halts `claude -p` in that situation. Because the release listed it as rolling out, it may not have appeared for everyone at once. When the switch is intended, pass `--allow-account-switch` or set `CLAUDE_CODE_DISABLE_ACCOUNT_DIALOG=1`. Either one lets the run continue.

**A script that watches the terminal no longer recognizes a dialog.**
Cause: the same release turned the key hints in dialogs to lower case, for example `enter to confirm`. A script that searches for the earlier text finds no match, so update the strings that it looks for.